Whether a token movement is coming in or going out is shown in TRES Finance data by a signed number: `-1` for an outflow and `1` for an inflow. The Claude Code skill `tres-tx-story`, which diagrams and explains a transaction from its hash, reads that number from each sub-transaction listed under `children[]`, alongside the amount and token symbol. The field that holds it is named `balanceFactor`.